A sales operations manager has a report agent scheduled for 9:00 on weekdays. Comparing the planned time with when the run really began, he finds it started a little late and asks whether the schedule is drifting.

The gap is expected. For an `anthropic_beta_deployment` managed with the Anthropic Terraform provider, each scheduled fire is offset by a small per-schedule jitter. The read-only list `schedule.cron.upcoming_runs_at` shows upcoming cron occurrences, and a run actually starts at or shortly after its listed time. With this schedule, a start slightly past 9:00 is normal:

```terraform
cron = {
  expression = "0 9 * * 1-5"
  timezone   = "America/Los_Angeles"
}
```

To see when the most recent scheduled run really started, he reads `schedule.cron.last_run_at`.